Hanover Park is a plugin listed in the Claude marketplace. It connects Claude with the data that a user keeps in Hanover Park. The marketplace listing sums up the plugin in one line: "Run your investment firm in real-time with access to portfolio, accounting, performance and LP data." LP here stands for limited partner, an investor in a fund.